A passage in a local (on-machine) transcript from Anthropic's Compliance API may look like something the user wrote without being so. One kind of material shows up there when the client sends it as message content, and nothing sets it apart from other user text. Remote transcripts of cloud sessions include this material too. It is skill content.